For customers who reached Claude through a cloud provider, batch support differed by platform on October 8, 2024. Amazon Bedrock customers already had batch inference available to them, while those on Google Cloud's Vertex AI were told that batch processing was "coming soon." Anthropic gave this status in the post that introduced its Message Batches API, which processes large volumes of queries asynchronously.